The Planning Center listing in the Claude marketplace names 24 tools for working with church data. Their names divide into two families by prefix. Five begin with `groups_`, such as `groups_events` and `groups_search`. The other nineteen begin with `people_`, such as `people_search` and `people_households`. No tool on the list has a prefix other than these two.